**My Python tool captures web pages for Claude. When a page fails to load I still have a PNG of the broken state, and I'd love for the model to actually see it. Can a failing tool send a picture back?**

Yes. In the Anthropic Python SDK, a function decorated with `@beta_tool` can raise `ToolError` with a list of content blocks, combining an explanation and a base64 image. In this example, `result` comes from your own `capture` function:

```py
from anthropic.lib.tools import ToolError

result = capture(url)
if result.error:
    raise ToolError([
        {"type": "text", "text": f"Failed to load page: {result.error}"},
        {"type": "image", "source": {"type": "base64", "data": result.screenshot, "media_type": "image/png"}},
    ])
```

The model gets both the message and the screenshot. An exception applies to the SDK's browser and computer toolsets: from those, only a `ToolError`'s text blocks are sent.